How long does the record of an agent run stick around? In the Claude Managed Agents beta, a transcript has no removal point other than your own deletion of it, because sessions are resources that hold state. Developers should therefore treat the product as outside zero data retention, abbreviated ZDR. Only self-hosted Managed Agents covered by Legacy ZDR are exempt from that ineligibility.